The supplier-quote-request skill in the Claude for Manufacturing plugin tells Claude to print the sourcing tracking table in every run's output, whether or not it was saved. If the Open work page cannot be written that session, Claude is to say so in one line: "Not saved: your Open work page couldn't be written ([reason]). Paste this table back next time and I'll pick up from it." It must never say the event is being tracked. With neither a stored block nor a pasted table, Claude asks which suppliers were sent what and when.